Reviewing a Claude Managed Agents webhook handler, a developer may find code that pulls the session ID from the generic `id` inside `data` and appears to work. It works on a payload like the example `session.status_idled` event, where both fields contain `session_01XYZ...`. The generic `data.id` is deprecated, however, and the handler should move to the field that names its resource, `data.session_id`. With the Anthropic Python SDK, where `data` is the verified event's `data` object, the corrected lookup is:

```python
session = client.beta.sessions.retrieve(data.session_id)
```